**Options when the eval is too blurry to see the gain**

*Okay, so the uncertainty on my Claude eval is wider than the improvement I care about. Do I give up, or is there something to adjust?*

You have three adjustments. Run more reps, meaning more repeated runs of each case. Add more cases to the eval. Or switch to a finer-grained metric. `/claude-api hillclimb` offers these when the noise floor (the paired-difference confidence-interval half-width on the target metric) is bigger than either the headroom above the baseline or the smallest improvement you would act on.

You also caught it at the right moment. The comparison belongs at the baseline, before the loop of edits and re-runs begins. Discovering it after five rounds means those five rounds could never have shown a real win.